A maker of 3D-printed kayak fittings has a Claude research agent whose prompt says only "find a good filament." The developer can't tell when an answer is finished or how far to trust it.

Claude's latest models can find and synthesize information from many sources, and Anthropic recommends three things for research prompts. First, define success: for instance, three filaments compared on saltwater and sunlight resistance, with one recommendation. Second, ask Claude to verify information across multiple sources, so one vendor page doesn't settle a claim. Third, for complex tasks, request a structured approach: develop competing hypotheses, track confidence levels in progress notes, self-critique the plan regularly, and keep a hypothesis tree or research notes file.

The third step would suit a larger job, like tracing cracked fittings through hundreds of test reports, because it helps Claude work through large corpora methodically and critique its findings iteratively.